Rosalind, a freelance translator on Claude Pro, had months of chats piled up: quick vocabulary checks she would never reopen, a few long client projects with vague titles, and one test chat she started by mistake. She wondered whether she had to live with the clutter.

She does not. Claude's consumer products, such as Claude Free, Pro and Max, and Claude Code when used by accounts on those plans, let users delete an individual conversation, rename one, or delete several at once. For the mistaken chat, Rosalind opens it, clicks its name at the top of the screen and selects "Delete". For the client projects, she clicks the name the same way and selects "Rename". For the vocabulary checks, she opens Recents through "View all", checks each conversation's selection box and clicks "Delete Selected".